A missing "Export data" button under Settings > Privacy is, for a member of a Claude Team or Enterprise organization, a reason to check with an owner. On these plans, members can export their own chats only after an Owner or Primary Owner has switched on a setting for the organization. The setting to ask about is called "Allow members to export their own data".